The maintainer of an open-source commit-message tool ships one long built-in prompt. Hundreds of people run the tool under their own Claude API organizations, and she hopes the first run of the day makes that prompt cheaper for everyone else.

Prompt caching won't spread that way. Caches are never shared across organizations, even for identical prompts, and on some platforms they are also isolated by workspace within an organization. Each user's organization writes and reads its own entries.

Inside those boundaries, matching depends on the cache key, a cryptographic hash of the prompt up to the cache control point. Only a request with an identical prompt can access that entry. `cache_control` is safe to use anywhere in a prompt, but reads require a stable prefix. She should mark the end of the built-in prompt, ahead of each changing code diff, so a user's repeat runs can hit.